**Q: I want to sell things from my WordPress site, look it over first, and then put it live. Does Claude's Build with WordPress plugin have anything for that part?**

It does. Build with WordPress, a plugin listed in the Claude plugin marketplace on claude.com, includes skills for WooCommerce and Jetpack. Skills are the parts of the plugin that activate automatically when you ask Claude to build a WordPress project. The listing says the WooCommerce and Jetpack skills "let you add commerce, preview, and deploy," which matches your three steps of selling, reviewing and going live. For the store itself, the listing offers a sample prompt: "Help me plan a WooCommerce store for my bakery."